The head of strategy at a regional chain was skeptical that an AI model would do more than confirm whatever explanation executives already favored. Anthropic's demo with a hypothetical retail company addresses that doubt. Asked to test leadership's four theories for slowed revenue growth, Claude Opus 5.5 found that the data supported none of them, though one couldn't be fully ruled out. It then offered an explanation nobody had raised: new stores had opened too close to existing ones and were drawing sales away from them. The pattern was a little unclear with stores listed by city and became clear once they were filtered by proximity to a new store. Opus 5.5 backed the finding with a regression of the sales impact against that distance.